**Dividing the jobs when planning an agent chat product**

List what a chat product with an agent must do: draw the conversation, show progress, remember what was said, decide on tool calls and execute them somewhere. With Claude Managed Agents, currently in beta, drawing the conversation and rendering streamed events go to a chat framework. Keeping the transcript, running the agent loop and executing tools in a sandbox stay on the server side, where a managed session handles them.